**Worked example: finding and removing single items with the Zoom Phone API**

An administrator is tidying a Zoom Phone test setup and wants to remove four things: one member of a call queue, one blocked list, one of a user's call history records and one of that user's call logs. The endpoints come from the Phone reference in the partner-built Zoom plugin. Paths follow `https://api.zoom.us/v2`, and operation IDs, the names that identify operations, are given in parentheses.

First she looks at what exists:

```http
GET /phone/call_queues/{callQueueId}/members
GET /phone/blocked_list
GET /phone/users/{userId}/call_history
GET /phone/users/{userId}/call_logs
```

These list the queue's members (`listCallQueueMembers`), list blocked lists (`listBlockedList`), and get the user's call history (`phoneUserCallHistory`) and call logs (`phoneUserCallLogs`). To check one blocked list, she can GET `/phone/blocked_list/{blockedListId}` (`getABlockedList`). The user records also have sync endpoints, GET `/phone/users/{userId}/call_history/sync` (`syncUserCallHistory`) and GET `/phone/users/{userId}/call_logs/sync` (`syncUserCallLogs`).

Then she removes each item:

```http
DELETE /phone/call_queues/{callQueueId}/members/{memberId}
DELETE /phone/blocked_list/{blockedListId}
DELETE /phone/users/{userId}/call_history/{callLogId}
DELETE /phone/users/{userId}/call_logs/{callLogId}
```

The operations are `unassignMemberFromCallQueue`, `deleteABlockedList`, `deleteUserCallHistory` and `deleteCallLog`. She keeps `{memberId}` in the first path deliberately, because DELETE on `/phone/call_queues/{callQueueId}/members` alone is `unassignAllMembers` and would unassign every member.

Should she need a member back, POST on the members path adds members (`addMembersToCallQueue`). A blocked list can be created with POST `/phone/blocked_list` (`addAnumberToBlockedList`), or edited in place with PATCH `/phone/blocked_list/{blockedListId}` (`updateBlockedList`).